Three things that can go wrong in an automated prior authorization review each have a set response. Unavailable required MCP connectors produce an error naming the ones that are missing. A failed write of a waypoint file (a subskill's JSON output in `waypoints/`) leads to an error with the file path, a check of permissions and disk space, and an offer to retry. Starting Subskill 2 with no `waypoints/assessment.json` prompts a notice to finish Subskill 1 first. These are error handling rules of the prior-auth-review-skill in Anthropic's anthropics/healthcare repository.